**Q: Zoom is rejecting my request with "Invalid field" on both `start_time` and `type`. What values does it want?**

Both appear among the common field errors in the REST API common-errors reference of the partner-built Zoom plugin for Claude.

For `start_time`, "Invalid field" means the format is wrong. The fix is to send the value as `yyyy-MM-ddTHH:mm:ssZ`.

For `type`, the same message means the meeting type is invalid. The fix is to use 1, 2, 3, or 8.

These two problems show up together in the reference's sample validation response, which has code 300, the message "Validation Failed.", and one entry per rejected field in its `errors` array.